**Q: What AWS resources does the re:Invent 2025 long-horizon coding agent demo's CDK stack actually create to run the agent and keep its files?**

The infrastructure README of the archived repository anthropics/riv2025-long-horizon-coding-agent-demo lists four core resources. An ECS Fargate cluster provides managed container orchestration. An ECS service keeps one container always on, with `desiredCount: 1`. An ECR repository stores the container images. An EFS file system provides persistent file storage. That EFS data is also backed up: AWS Backup takes a snapshot of the file system every day and retains each snapshot for 35 days. So the agent runs as a single always-on Fargate container that pulls its image from ECR, while its persistent files live on EFS.